After handing independent subtasks to helper agents, known as subagents, Claude Fable 5 should carry on with its own work while they run. It should also step in whenever one of them wanders off course or lacks context that it needs. A prompt can ask for both behaviors. The design that matches them is asynchronous communication between the orchestrator (the delegating agent) and its subagents, which is preferred over blocking until each one comes back.